Redirecting an agent partway through graded work, for example toward a different focus in a financial model, is allowed in Claude Managed Agents (beta) but never required. Whether the nudge goes through depends on the session state. A session paused at `budget_reached` or waiting at `stop_reason: requires_action` takes settle events only and answers the nudge with a 400. With async tools, the `requires_action` state usually lets it through. The event used for this kind of mid-outcome steering is `user.message`.